While debugging a long request that a paralegal made in Claude for Word, an engineer opens the trace in his OpenTelemetry backend and finds that the prompt stops partway and ends in `…[truncated]`.

The Claude for M365 add-in made that cut itself. Prompt, reply, tool-input and tool-output attributes are truncated at 4,000 characters each by default and receive that trailing marker. To change the cap, set the `otlp_attr_max_chars` configuration key to a positive integer. Values are clamped to between 256 and 32,000.

Before raising it, he should confirm that both the collector and the tracing backend accept attribute values of that size. Many backends truncate or drop over-limit attributes at ingest, and a dropped span is lost from the audit trail entirely. With a raised cap, a prompt alone can also exceed the 64 KB total that browsers allow for requests sent as a task pane closes.